**Claude availability in South America**

Claude's supported locations in South America number eleven: Argentina, Bolivia, Brazil, Chile, Colombia, Ecuador, Guyana, Paraguay, Peru, Suriname and Uruguay. A supported location is a place where people can access Claude, Anthropic's AI assistant, and the full set is published in the Claude Help Center.